Changing `MAX_MCP_OUTPUT_TOKENS` in Claude Code doesn't affect every MCP tool. Tools without a declared limit follow it, and so do tools that return image data. Text from a tool that declares its own size limit ignores the variable and uses the tool's value instead. If adjusting the token variable makes no difference to a text-returning tool, check whether that tool sets `anthropic/maxResultSizeChars`.